**Six store-level operations**

`create`, `retrieve`, `update`, `list`, `archive` and `delete` are the operations available on a memory store in Claude Managed Agents. Memory stores are a beta feature that lets an agent carry information, such as user preferences or project conventions, from one session to the next. These six act on the store as a whole; the memories inside it and their versions have endpoints of their own. Among them, `list` omits archived stores by default, `archive` cannot be reversed, and `delete` removes the store's memories and versions as well.